REST API OAuth tokens and JWT app-type tokens are not the same thing as a Zoom Meeting SDK signature, and mixing them up is a typical mistake. So is passing a meeting number that still has non-digits in it instead of stripping the formatting. Timing causes trouble too, through client/server clock skew or an `exp` payload value set too long or too short. These errors appear as the typical signature mistakes in the Meeting SDK forum-questions reference of the partner-built Zoom plugin for Claude.